**If an admin turns down a request for the Developer role, nothing about that member changes. So there's nothing in the compliance log, right?**

There is a record. The Compliance API activity feed, `GET /v1/compliance/activities`, has an `admin_request_resolved` activity for a member's request for admin action being approved or dismissed, and a request for the Developer role is one example. The activity is recorded even when the decision changed nothing else about the member.

A dismissed role request therefore still appears in the feed. Filter with `activity_types[]=admin_request_resolved` and check the `decision` field for `"dismissed"` to find it.